A price comparison agent on the Claude API queries 25 shops in parallel in a single turn. Its developer counts 25 tool calls and 25 results, worries that this much new material will stop the earlier conversation from being reused, and plans to throttle the agent to a few calls per turn.

Throttling is not needed for that reason. Prompt caching searches backward from a `cache_control` breakpoint for an entry written by an earlier request, checking at most 20 positions. On the Claude API, consecutive `tool_use` blocks (the tool calls) are counted together as one position. Consecutive `tool_result` blocks (the returned outputs) likewise collapse into one position.

The 25 calls and 25 results thus occupy two positions when each group is an unbroken run. A turn heavy with parallel tool calls does not, by itself, move the prior request's entry beyond the window. Other blocks added in the turn still count.